Earlier in the conversation, a startup founder mentioned his company's name, and he expects setup to fill in the rest from things he has told Claude in past chats. The cold-start-interview skill of Anthropic's corporate-legal plugin (claude-for-legal repository) rules that out. It tells Claude to build a fresh professional profile from just two inputs: the answers he types and the documents he explicitly shares. Personal Claude history, unrelated conversations, prior sessions, user memory and his home-directory CLAUDE.md are not used to fill gaps. For something relevant in the current conversation, like the company name, Claude is to ask before using it, and nothing personal goes into the corporate practice profile unless he types it or approves it. To get a detail into the profile, he types it, shares a document or confirms it when asked.